After reading Anthropic's privacy policy with Claude's help, neuroscience PhD student Adaeze liked what she found and concluded that she was free to upload anything from her project. That conclusion skips a step. A privacy policy tells her what the provider does with her material, and it does not settle what she is allowed to share. As the Claude Academy course AI Fluency for Scientists (beta) points out, a scientist's institution, funders and data agreements decide what can be shared, and their rules may be stricter than the policy. So Adaeze has two separate questions. The policy answers how an upload is stored and used. Her institution, her funders and any data agreements answer whether she may upload it to Claude or any other AI tool.